**Troubleshooting: `GET /v1/organizations/connector_requests` (Claude API, Connectors API beta)**

This endpoint lists Connector Requests, each of which groups the requests that members made in claude.ai's connector directory for one connector.

*The call returns 404.* Check the headers first. A request that lacks `anthropic-beta: ce-connectors-2026-09-16` gets a `404` that looks exactly as if the endpoint did not exist. Next, look at the `organization_id` query parameter if you sent one. A 404 comes back when the named organization is not a child of the key's parent organization, when the Connectors API is not available in that organization, or when a key that may read only its own organization names a different one.

*You are unsure whether your organization qualifies.* The beta is limited to Claude Enterprise organizations. Claude Platform (Claude Console) organizations are excluded, as are organizations with HIPAA readiness enabled.

*The call returns 400.* An `organization_id` must be the organization's UUID or its `org_`-prefixed ID, and any other value produces a 400. The endpoint also has its own 400 error, `too_many_connector_requests`, which appears as the value of `error.details.error_code` in the response body. The general HTTP errors of the Claude API can occur here too.

*A decision is missing from the results.* Reads can lag. A recent decision or block change may not show right away, whether it was made through the Connectors API or in claude.ai.

*A Connector Request has disappeared.* Only current members' requests count. When a member leaves, their requests stop counting, and a Connector Request whose last requester has left is no longer returned.